Bitcode is not supported by the Zoom SDK on iOS, according to the SDK Size Optimization guide in the Zoom plugin for Claude. The guide attributes this to the SDK's internal dependencies and lists Bitcode among the approaches that do not work for reducing app size. It also notes that Apple no longer requires Bitcode, and it ties that statement to Xcode 15 and later.